Claude Code's `/ship` handles a pull request from a fork differently by host. On GitHub, add a remote for the parent repository; if you can't push to that parent, the watch (Claude's ongoing work on the pull request) runs only until another person comments or reviews. On GitLab, Bitbucket, and Azure DevOps, Claude can't see the fork pull request's checks or comments, and you name the base yourself:

```
/ship upstream/main
```